**Briefing: who owns an AI-native SDLC rollout**

In "The path to an AI-native SDLC: where and how to start", published on December 17, 2026, Anthropic authors Louis Claxton, Reshmi Krishna and Bernard Park list the owners that most organizations need when bringing AI into each stage of the software development lifecycle (SDLC).

**Executive sponsor.** One sponsor covers engineering, security and assurance. This person is the directly responsible individual (DRI) for priorities and agrees to one approach for all teams.

**Product owner.** This role owns the specs and the intent, and the intent states what to build.

**Tech lead.** The review policy is written by the tech lead.

**Security lead.** Security needs an owner from the start. Claude Code's security tools run in addition to the scanners an organization already uses. If a team can't use Anthropic's managed products, the practices still apply, and the team can run `/security-review` and the open-source security review GitHub Action itself.

**Platform engineer and release or change manager.** These two build and run the approval gates.

Alongside these roles, the article sorts a team's code into three risk tiers that set what people review. Exploration code, such as prototypes and throwaway scripts, carries the lowest risk, and people review its output. Routine code, such as small, well-tested changes, calls for people to review test results and findings. Critical code, such as payments and authentication, carries the highest risk, and people review every step from spec to release.